`logLevel` and `ANTHROPIC_LOG` both set the log level of the Anthropic TypeScript SDK. The first is a client option, the second an environment variable, and the option overrides the variable. Five levels exist, listed here from most to least verbose:

* `'debug'`: debug messages, info, warnings and errors
* `'info'`: info messages, warnings and errors
* `'warn'`: warnings and errors, the default
* `'error'`: errors only
* `'off'`: no log messages

```typescript
const client = new Anthropic({ logLevel: "info" });
```